**Q: We don't have fancy incident tooling. I assume oncall-kit will design an incident process for us during setup?**

It won't. The `oncall-setup` skill in Anthropic's oncall-kit repository tells Claude never to invent a new incident process during setup. Claude is to ask how the team declares an incident today and bind the `incidents` capability, which names where incident records live, to that practice. Extra tooling isn't required, because threads in the on-call channel are the zero-infrastructure default. The alternatives are per-incident channels (if the team's incident tooling provisions them), pager incident objects, or tickets.